**Q: We're automating onboarding. How do I put a new hire on a PagerDuty team with the right role, and attach an escalation policy to that team?**

Membership goes through `/teams/{id}/users/{uid}`: `PUT` adds the user and `DELETE` removes them. The pagerduty-api skill in Anthropic's claude-tag-plugins repository lists three roles for the `PUT` body, `manager`, `responder` and `observer`:

```json
{"role":"responder"}
```

Afterwards, `GET /teams/{id}/members` lists the team's members along with each one's role, so you can confirm the change. Escalation policies follow a similar pattern: `PUT /teams/{id}/escalation_policies/{eid}` associates a policy with the team, and `DELETE` on the same path dissociates it.